A university's research computing group pays for Claude Enterprise by the seat. A developer there is about to automate per-person spending caps for lab staff and wants to know whether any setting must change first.

The Spend Limits API handles the caps, and its setup depends on how the Enterprise plan is billed. Usage-based Enterprise plans need no usage credits setup. Seat-based Enterprise plans, like this group's, must turn on usage credits before using the API.

The switch is in claude.ai Organization settings, at https://claude.ai/admin-settings/usage. Its label reads either **Turn on usage credits** or **Enable extra usage**, so the developer should look for both wordings. If she can't turn the toggle on herself, she can ask the primary owner, an organization owner, or the Anthropic account team for help.